Endpoint families are how the Compliance API groups sessions for Claude Enterprise organizations, and there are two. The local family, `/v1/compliance/apps/sessions/local`, returns sessions that run on users' machines. The remote family, `/v1/compliance/apps/sessions/remote`, returns sessions in the cloud in Anthropic-managed environments, plus Claude Tag sessions on a self-hosted runner pool and new projects experience sessions wherever they run. Each family is read-only, and responses name the product in `product_surface`.